**Release verification for MCP tunnels in Claude Enterprise**

Release verification is a step that comes before deployment of an MCP tunnel release in Claude Enterprise. You verify the release first and deploy it afterward. The step does not depend on the deployment method: an install with Helm on Kubernetes and an install with Docker Compose on a Linux host both use the same verification step.